**Reading the Ask Aya Beta Results: Action and Trust Compared**

Ask Aya, built on Claude by the National Domestic Workers Alliance (NDWA), was tested in a beta with 35 English- and Spanish-speaking domestic workers. Anthropic's case study reports two groups of results.

| Group | Measure | Result |
|---|---|---|
| Workplace | Applied Ask Aya's advice | 93% |
| Workplace | Negotiated a pay increase | 25% |
| Workplace | Felt more influence over pay | 61% |
| Workplace | Felt more prepared to resolve conflicts with an employer | 50% |
| Trust | Began very skeptical of AI | Almost half |
| Trust | Left more comfortable using Ask Aya than any other chatbot | 50% |
| Trust | Low-trust participants who took concrete workplace action | 93% |

The trust figures come from Laura Liibbe, NDWA's Senior Director of Product. The number 93% appears twice with different meanings. The first describes beta testers who applied the advice, and the second covers only participants who expressed low trust in AI.

The workplace figures relate to how domestic work is arranged. Such a worker usually has no coworkers, no manager to escalate to, and no HR department. The work was outside many basic protections, like minimum wage and social security, for decades. Although some of this has changed, enforcement and any negotiation beyond the legal minimum still fall to the individual.

Trust also shaped how Ask Aya handles data. NDWA has a zero-data retention agreement with Anthropic and built systems to anonymize and aggregate conversations, so it can follow themes while respecting user privacy. President and co-founder Ai-jen Poo said worker organizations are "one of the last institutions that working people actually do trust," adding, "and so it's worth not having that data, because it's worth more than anything."